**Q: Fetch one skill, remove one skill. Claude platform Skills API. Which calls?**

Use Get Skill and Delete Skill. The two share a path that ends in the skill's ID and differ only in HTTP method:

```
GET    /v1/skills/{skill_id}    Get Skill
DELETE /v1/skills/{skill_id}    Delete Skill
```

Replace `{skill_id}` with the identifier of the skill in question. Get Skill is the **GET** request, and Delete Skill is the **DELETE** request. A **GET** without the ID, sent to `/v1/skills`, is a different operation, List Skills.